A user of Claude Desktop can still pick Claude.ai sign-in at the login screen after an administrator has configured a third-party backend through `inferenceProvider`, and in that case the app does not open in third-party mode. To stop offering the option in a Claude Desktop on 3P deployment, the administrator adds one more managed-configuration key: either `deploymentMode` with the value `3p`, or `disableDeploymentModeChooser`.